A product manager for a study app is reviewing a prototype in which Claude can look things up in Wolfram Alpha. The developer left the lookup labeled "runs a query", and she wants wording that tells Claude what the lookup is good for. That wording belongs in the tool's `description` field, the part of a tool definition that explains its purpose to Claude. The Claude Cookbook recipe "Using the Wolfram Alpha LLM API as a tool with Claude" (April 3, 2024, Python, model `claude-haiku-5-5`) uses this text for its `wolfram_alpha` tool:

```python
"description": "A tool that allows querying the Wolfram Alpha knowledge base. Useful for mathematical calculations, scientific data, and general knowledge questions.",
```

The first sentence states what the tool does, which is querying the Wolfram Alpha knowledge base. The second names three kinds of use: mathematical calculations, scientific data, and general knowledge questions.